File permissions on skill files become your job only if you implement the skills download yourself for a self-hosted Claude Managed Agents sandbox. The `ant` CLI and the SDK set the executable mark without any extra step. In the standard flow, the agent's attached skills are fetched ahead of the first tool call into a `skills/<name>/` folder under the working directory, and the SDK component that does this, once supplied with `client` and `session_id`, is `AgentToolContext`.